The Zoom plugin is a partner-built Claude plugin for planning, building and debugging Zoom integrations, kept in Anthropic's knowledge-work-plugins GitHub repository. Among its Zoom Video SDK material is a Windows guide titled "Screen Share Subscription - Complete Guide". It explains why subscribing to a shared screen differs from subscribing to video, and it supplies C++ code for two approaches: the Canvas API and the Raw Data Pipe.